**Q: Designer here, not a backend person. I want a little "working on…" line in our Claude-powered UI, without dumping its reasoning on screen. What can the Claude Platform give us?**

Two thinking features suit this, and they appear at different moments.

Thinking titles are short status lines saying what Claude is working on. They are streamed while Claude thinks, which matches your "working on…" line closely.

Progress updates are short notes that Claude writes between tool calls. They come back as text while the reasoning stays hidden, so they fit an agent that runs several tools in a row and needs to tell the user where it stands.

Ask your developers for titles to cover thinking time and progress updates to cover the gaps between tool calls.